# Look-alike terms in Security posture results

Each control in the Compliance API's Security posture response has a `status` (the reason for its result), a `rating` (the result) and an `attestation` that is an object or `null`. Several values resemble each other and mean different things.

**`review` and `review_due`.** These are unrelated. `review` is a status for an automatic control whose current value is looser than recommended. `review_due` is an attestation `state` saying that the end date has come.

**`review` and `failed`.** Both statuses are rated `failed`. `review` occurs only on automatic controls. `failed` occurs on automatic and manual ones, either because the value misses the recommendation or because an attestation that the response omits produces that result. No field states the kind of control, but a `failed` entry with a `null` `current_value` is manual.

**`in_force` and a `null` state.** Both mean that the attestation is in effect, and the `null` form appears only on manual controls. `review_due`, `setting_changed`, `check_passing` and any unrecognized state mean that it is not in effect.

**`attested_completed` and `attested_accepted_risk`.** A manual control gets the first when a Completed (`completed`) attestation is in effect, and the second for Accepted risk (`accepted_risk`). Both are rated `passed`.

**`not_attested` and `attestation_not_enabled`.** Both manual statuses carry the rating `not_attested`. The first means that no attestation is in effect. The second means that nobody can attest, and the Security posture page labels it Descriptive.

**`descriptive`, `not_applicable` and `not_evaluated`.** All three are rated `descriptive`. They mean, in order, an information-only control that is reported without being rated, a control that does not apply to the organization, and a control whose setting could not be read. `not_evaluated` also covers an unreadable setting that decides whether the control applies.